**Where the model's reply appears in a review item**

A reviewer who wants Claude's answer to a flagged request will find a Message object with the role `assistant`. The sample returned by the beta Compliance API's Get Review Item call shows the reply text in `content`, token counts in `usage`, and `end_turn` in `stop_reason`, next to `id`, `model`, `container`, `context_management`, `stop_sequence`, `incomplete_content` and `input_transformations`. It omits thinking blocks and unpublished fields, and it can be null, for example after a client disconnected. The path to this `"type": "message"` object is `details.content.response`.